A sports analytics site has Claude run Python every night to compute player rankings. The maintainer has put off updating the integration for months, fearing that a sandbox built around shell commands would break the Python routines he depends on.

He is using `code_execution_20250522`, the legacy Python-only version of the Claude API's code execution tool, which lets Claude run code in a sandboxed container. The current versions, `code_execution_20250825` and later, are backward compatible with it. Python execution behaves exactly as it did, and a workflow that uses only Python needs no modification. Bash commands and file operations become available as well.

To upgrade, he sets the tool's `type` to `code_execution_20250825` or a later version. One separate check remains: if his site parses responses in code, it must handle the new result types, such as `bash_code_execution_result`, because the API stops sending the older Python execution blocks.